**I assumed the integration-management skill in claude-for-legal would also handle merging IT systems and redesigning the org chart after an acquisition. Is that right?**

No. The integration-management skill, part of the corporate-legal plugin in Anthropic's anthropics/claude-for-legal repository, excludes business integration, IT systems and HR org design from its scope. It calls itself the program management layer for post-closing integration and limits itself to the legal workstream: consents, contract assignments, entity rationalization, IP recordals, and obligations under the purchase agreement (PA). Its purpose statement frames the handoff bluntly: "Outside counsel closes the deal. Legal inherits the mess." Within that legal work, it tracks what is done, what is due, what is blocked, and what needs a decision.